An illustrator between commissions has added a freelance marketplace to Claude and is reading through its list of tools. He wants to know which ones do the searching, and how to tell them apart from the tools of anything else he has connected.

In the Upwork plugin for Claude, every listed tool name begins with the prefix `upwork__`, which is the word "upwork" followed by two underscores. The search tools continue with `find_`, and the plugin's listing shows these three:

```
upwork__find_freelancers
upwork__find_jobs
upwork__find_saved_jobs
```

Going by their names, `upwork__find_jobs` and `upwork__find_saved_jobs` concern the illustrator's side, since the plugin lets freelancers find work and track jobs. The remaining one, `upwork__find_freelancers`, matches the client side, where the plugin is used to search for and hire talent.